**Reading note: accepted lines, committed lines and estimates in Claude Code analytics**

Claude Code usage analytics reports several kinds of number, and they come from different places.

*Accepted* figures are on the Usage tab, which refreshes daily. Lines of code accepted totals the lines that the team took from Claude Code suggestions, and lines accepted over time shows them per day. Suggestion accept rate is the share of suggestions accepted, as a percentage. The tab also carries activity trends, a daily view of active users and sessions, and top commands, the Claude Code commands that the organization uses most often.

*Committed* and *merged* figures come from contribution metrics, a public beta for Team and Enterprise organizations that needs GitHub Cloud and excludes Console users and organizations with zero data retention (ZDR) enabled for Claude Code. Its data is gathered by correlating Claude Code session activity with commits and pull requests on GitHub. Lines of code committed and pull requests merged are each reported with and without Claude Code assistance, at organization level and at user level. A third metric, pull requests opened per user, shows individual activity across the team.

*Estimated* figures, such as estimated productivity lift and estimated annual value, are on the Value tab. They depend on assumptions that you can inspect and change: each formula is displayed inline, and clicking an input lets you set it to your organization's own assumption, after which the estimates recalculate.